Two tools on a Python MCP server that perform similar operations should return the same kind of result, and what they output should be validated and formatted properly. Logic that several tools need should live in reusable functions instead of being repeated. A developer confirms these three points before finalizing a server by working through the Implementation Quality items in the Python MCP Server Implementation Guide, which belongs to the mcp-builder skill in the anthropics/skills repository.